Import `BetaConfirmContext` from `anthropic.tools.browser` in Python or from `@anthropic-ai/sdk/helpers/beta/toolsets` in TypeScript. It types the argument of a `confirm` approval callable in Anthropic's beta browser toolset and carries `member` (the action), `input`, and `tab_url` (`tabURL` in TypeScript). Python converts the input to a dictionary, whereas TypeScript hands `ctx.input` on directly. A tab may have no URL, and the callable must cope with that:

```python
name = context.member
data = context.input.to_dict()
page = context.tab_url  # None when the tab has no URL
```